Oskar coordinates a data-engineering team whose multi-agent jobs vary a lot in scale. He wants a shared expectation for how many agents a job should aim to use, written in a file rather than chosen by hand in a menu.

Since Claude Code 2.1.219, dynamic workflows default to a medium size guideline, which means aiming for fewer than 15 agents. An individual can pick another size, or unrestricted, with the Dynamic workflow size option in `/config`.

The same release gave Oskar what he was after: the `workflowSizeGuideline` settings key, which sets the guideline from any settings file. While a settings file sets it, the Dynamic workflow size row is hidden in `/config`, so a teammate who can't find that row is seeing the file take effect. The guideline is advisory, a target to aim for.